**Review of a draft announcement for unified Claude**

An admin at a Claude Enterprise organization wrote this note from memory and asked a colleague to compare it with the end-user rollout kit on Claude Academy, whose pieces admins copy, complete and send under their own name.

> On [date], everyone gets the new Claude, which combines chat and Cowork. Save your old chats first. Claude now turns every request into a full task, and anyone can use local folders.

**Before sending.** Confirm eligibility. The kit does not apply to organizations using zero data retention for Claude Code, the HIPAA-ready configuration, or customer-managed encryption keys, because unified Claude isn't yet available to them.

**"Everyone gets the new Claude."** The kit supports a rollout in stages. Its announcement gives one date for a pilot group or team and a later one for everyone else. Add both.

**"Save your old chats first."** Remove this. Chats, projects and session history carry over. The one detail worth adding is that sessions run locally stay on that computer.

**"Every request into a full task."** This is wrong. A quick question still gets a quick answer. Claude does the whole piece of work and returns a finished document, analysis or deck to review when the request needs code or files.

**"Anyone can use local folders."** Two conditions are missing. Local folders and applications are reached through the Claude desktop app, and only if the organization allows it.

**Format.** The draft is too thin for an email. The announcement template comes in two versions, a full email and a shorter message for an internal messaging tool, so start from whichever suits the channel.